**Q: After my code runs Claude's browser actions, how do I report back? Would one summary result for the whole turn do?**

A single summary is not enough. With the browser use toolset (`browser_toolset_20260801`), send a new `user` message holding one `tool_result` for each `tool_use` block. Set `tool_use_id` to the call's `id`, and repeat the call's `toolset_name` on the result. For a turn with one call, the message looks like this:

```json
{
  "role": "user",
  "content": [
    {
      "type": "tool_result",
      "tool_use_id": "toolu_01D7FLrfh4GYq7yT1ULFeyMV",
      "toolset_name": "browser",
      "content": [{ "type": "text", "text": "Clicked element ref_3." }]
    }
  ]
}
```

A turn with three calls needs three results in that same message. If any call goes unanswered, the Claude API rejects the next request, so failed and skipped calls need results too.